"Which goes first, the bucket or the registration with Anthropic?" asks Priya, a release engineer at a game studio who is ordering the steps of a deployment pipeline.

The bucket goes first, together with Anthropic's access to it. In the Anthropic Terraform provider (public beta), `anthropic_beta_external_storage` stands for a bucket in the organization's own cloud account that receives inference data from Anthropic. Creating this resource also activates the storage, and activation is the moment when Anthropic checks the bucket. Priya's pipeline should set up the bucket, grant Anthropic access, and only then apply the resource.

If one of the checks fails, the apply fails and shows which checks failed. She can read that output, fix the bucket or the access, and apply again. That next apply replaces the storage.